Composer is the Claude-powered AI agent from Vapi, an enterprise voice agent platform, that lets anyone build and configure voice agents through natural-language conversation. Inside Composer, Claude has access to a tool suite that mirrors the full Vapi API. It selects and invokes the right tools and streams results back to the user, and any action that mutates state goes through an approve/deny flow. The loop is multi-turn and persists across sessions.